**Troubleshooting: `system.message` on a Claude Managed Agents session**

*Symptom.* A team using Claude Managed Agents (beta) wants to add system-level context partway through a session. They send a `system.message` event, which is meant to append context that applies to this turn and later ones, and it does not work for one of their agents.

*Check the event shape.* A `system.message` travels in the SendEvents envelope used by `user.message`, and only the type differs:

```json
{
  "events": [
    {
      "type": "system.message",
      "content": [{ "type": "text", "text": "Use metric units." }]
    }
  ]
}
```

*Check the primary model.* Eligibility is judged on the agent's primary model and on no other. Claude Sonnet 5 lacks support, whereas Claude Sonnet 5.5 and later have it. In the Opus line, support starts at Claude Opus 4.8 and continues in later versions. Claude Haiku 5.5 qualifies too, as do Claude Fable 5, 5.1 and 5.2 and Claude Mythos 5, 5.1 and 5.2.

*Check where it was sent.* The `initial_events` field at session creation accepts only `user.message` and `user.define_outcome`, so a `system.message` cannot be placed there.

*Check any agent update made as a fix.* If the team updates the agent to change its model and receives HTTP 409, the request conflicted with the agent's current state, as happens when the supplied `version` is stale. The error type is `conflict_error`. Handling code should test for the 409 status, because the wording of `message` is not stable.